Nadia has been asked to schedule the kickoff meeting for her publisher's switch from Claude Enterprise to running Claude through its own cloud account. She doesn't know who has to be in the room or what they should bring.

Migrating to Claude Desktop on 3P, the version of Claude Desktop that sends inference through a third-party provider, requires three things on the people and tooling side:

- An Owner or Primary Owner of the Claude Enterprise organization. Only the Primary Owner can run an organization export.
- An admin for the cloud account, project, or subscription that will run inference.
- A way to deliver settings to devices: the Enterprise Admin Console, an MDM profile, or a bootstrap server.

Nadia invites the Primary Owner because the publisher wants an organization export. She also invites the cloud admin and the endpoint engineer who maintains the MDM profiles.